**One `MessageCreateParams` object serves as a template in several places in my Java app. If one caller needs a higher token limit, will the change leak into the others?**

It won't. Request and response objects in the Anthropic Java SDK have no setters, so a caller changes a built object by copying it. `toBuilder()` converts the instance back to a builder, and `build()` produces the modified copy.

```java
MessageCreateParams params = MessageCreateParams.builder()
    .maxTokens(1024L)
    .addUserMessage("Hello, Claude")
    .model(Model.CLAUDE_OPUS_5_6)
    .build();

MessageCreateParams larger = params.toBuilder()
    .maxTokens(2048L)
    .build();
```

Changing a builder has no effect on an object that was already built. Here `larger` has a `maxTokens` of 2048, and `params` keeps all of its original values, including 1024.